A custom tool result has to state which call it responds to. In Claude Managed Agents (beta), that reference is the id of the event that made the call, an `agent.custom_tool_use` event whose id resembles `sevt_abc123`. Not every such event qualifies for a result: one whose `evaluated_permission` is `deny` never gets an answer, and one marked `ask` needs confirmation before the tool runs. For a call that passes these checks, Java code hands the event id to the builder method `customToolUseId`:

```java
var result = BetaManagedAgentsUserCustomToolResultEventParams.builder()
    .customToolUseId("sevt_abc123") // id of the agent.custom_tool_use event
    .addTextContent("All 42 tests passed.")
    .build();
```